One Slack channel can have wider search than its workspace in Claude Tag. With the workspace on **Only channels Claude is in** and the channel on **All public channels**, workspace search from that channel covers public channels across the workspace. Overrides can narrow as well as widen, because a channel's value outranks its workspace's, and a workspace's outranks the **Slack** page's, where **All public channels** applies until someone changes it. A workspace or channel that should follow the level above uses **Inherit**. The setting involved is **Channels Claude can search**.